# Decision guide: which Claude Agent SDK primitive fits the job

Anthropic's agent-sdk-workshop repository offers a way to compare the Python Claude Agent SDK's building blocks, or primitives, side by side. Its guided demo (`01-guided-demo`, on `claude-sonnet-4-6`) keeps the task fixed, a briefing on a fictional company, and runs the same agent four times with one switch changed each time. It moves from guessing at Stage 0 to searching data sources, delegating fact-checking to a sub-agent and recalling last session's preferences by Stage 3.

**Do you need only a prompted conversation?** Use `ClaudeSDKClient` with a `system_prompt`. Stage 0, basic chat, is built on this pair.

**Does the agent need data from your own code?** Use `@tool` together with `create_sdk_mcp_server`, the subject of Stage 1. A tool is an async Python function, and its `@tool` decorator needs three things from you:

- a name, which is what the model sees;
- a description, which tells the model when the tool applies;
- an input schema, for example `{"company": str, "topic": str}`, which the SDK turns into JSON Schema for you.

After the functions are written, `create_sdk_mcp_server()` packages them into one server object, which you place in the `mcp_servers` option of `ClaudeAgentOptions`.

**Should part of the work be delegated?** Use `AgentDefinition` with the `Task` tool. Stage 2 introduces this pair for sub-agents, which are helper agents that take on a piece of the job such as fact-checking.

| Need | Primitive | Demo stage |
|---|---|---|
| Basic chat | `ClaudeSDKClient` + `system_prompt` | 0 |
| Tools | `@tool` + `create_sdk_mcp_server` | 1 |
| Sub-agents | `AgentDefinition` + `Task` tool | 2 |